**Body parameter `installation_preference`**

`installation_preference` is the body parameter of Set Plugin Installation Setting, an endpoint of the Plugins API for Claude Enterprise organizations. It states the installation setting that the target, meaning the whole organization or one RBAC Group, is to hold for the Plugin. Its type is `PluginInstallationPreference`, and it takes one of four values: `required`, `auto_install`, `available` or `not_available`. A JSON body that selects the first looks like this:

```json
{
  "installation_preference": "required"
}
```